**Q: I'm new to these plugins and came across something called "slack-messaging" on GitHub. What is it, and where does it live?**

It is a skill inside the partner-built Slack plugin in the anthropics/knowledge-work-plugins GitHub repository. The file sits at `partner-built/slack/skills/slack-messaging/SKILL.md`, and its description reads: "Guidance for composing well-formatted, effective Slack messages using mrkdwn syntax". The word mrkdwn is the name of Slack's own markup syntax, which differs from standard Markdown. Besides a table of mrkdwn formatting and a list of common mistakes, the skill covers message structure, the etiquette of threads versus channels, and tone and audience.